`/claude-security` is the Claude Code command that opens the menu of the Claude Security plugin.

```
/claude-security
```

The menu offers the three jobs the plugin does. Scan codebase covers the whole repository or a scoped part of it. Scan changes covers the current branch's diff, a pull request's diff (with that pull request's branch checked out), or a single commit. Suggest patches takes a report's findings and turns them into patch files.